`x-order`, a custom keyword, and OpenAPI's `nullable` are examples of keywords outside JSON Schema. In Claude structured outputs, most such keywords return a 400 error, and the error names the offending keyword. They can enter a schema through Pydantic's `json_schema_extra`, Zod's `.meta()`, ArkType's `.configure()`, or an MCP server's schema that you send as a strict tool (`strict: true`). Some rules differ on Claude 5.5 and earlier models. This fragment is rejected:

```json
{ "type": "string", "x-order": 2 }
```